**"No errors in the logs" is a weak signal**

Weeks of successful responses can hide an application that alters earlier turns and invalidates Claude's thinking blocks. Without an opt-in, a request may see neither a 400 nor any dropped block. The missing opt-in is the preserved-thinking field that accepts `drop_block` or `error`. Default enforcement is the exception, and it covers the 5.6 models, Claude Fable 5.2 and Claude Mythos 5.2, plus Claude Mythos 5.1 on the Claude API, Vertex and Foundry. There the 400 arrives even when the request has only the check's header and leaves the field unset.